**Q: I've always cranked reasoning up for coding agents and got better results. Surely the same holds when Claude is clicking around a desktop, so more thinking is always better?**

No. Anthropic's May 2026 article "Best practices for computer and browser use with Claude", whose recommendations cover the Claude 4.6 family (Opus 4.6, Sonnet 4.6, Haiku 4.5) and Claude Opus 4.7, says more thinking doesn't always help with UI automation. Its reasoning is that these tasks are fundamentally different from coding or math problems. Most computer use actions are perceptual and mechanical: the model has to identify the right element on screen and click in the right place. That work is not deeply logical in the way a math problem is. Anthropic notes that its findings come from internal experimentation and may be updated as new models and techniques emerge.